**Four mistaken beliefs about Claude prompt cache durations**

Claude's prompt cache offers a 5-minute default and a 1-hour duration. These beliefs about them are wrong.

**"The longer duration is the safe choice."** It is more expensive to write: 2x the input price against 1.25x. When turns come seconds apart, the extra lifetime goes unused. With no pauses, Anthropic measured the default at about 19% cheaper than the 1-hour setting on Claude Sonnet 5.5 and about 15% to 18% cheaper on Claude Opus 5.5.

**"Very long breaks call for the 1-hour cache."** A gap over an hour outlasts both durations, and the 1-hour setting then pays its higher write price to store the prefix again. On any model, stay with the default when about 60% or more of the pauses over 5 minutes also pass the hour mark.

**"A keep-alive request can rescue an expired entry."** A keep-alive request, which is a replay with `max_tokens: 0`, only refreshes an entry that still exists. After expiry it is treated like any other request and re-writes the prefix. A miss on either duration charges the full prefix at the write price instead of the read price.

**"The duration can be switched later for free."** In Anthropic's test, the first 1-hour turn added to a conversation cached at 5 minutes wrote the whole prompt again, one time. At 100,000 tokens on Claude Opus 5.5 that cost $0.80 USD, where a turn reading the cache paid $0.02 USD of input. Pick the duration when the conversation opens, by counting the gaps between consecutive requests and matching them to Anthropic's rules. A rule naming your model overrides an any-model rule.